The deal-tracker skill, from the investment-banking plugin in Anthropic's anthropics/financial-services repository, uses two short lists to classify a mandate during Deal Setup. Deal type is one of four options: sell-side, buy-side, financing or restructuring. Role, meaning the bank's part in the deal, is one of three: lead advisor, co-advisor or fairness opinion. The two are captured as separate fields for every deal.